**Hiding a skill without editing code**

Testing whether a main agent needs a newly written skill means running that domain's tasks again without it. Two practical points apply. Because the extra run costs money, it belongs in the very first statement of how big the fold is, the fold being the conversion of a subagent into a skill and tools. And to avoid touching code for the test, the skill is hidden with a switch; one is provided in `templates/skill_loader.py`. Both points come from Step 3 of Anthropic's single-agent-loop-kit.